Claude Managed Agents, Anthropic's pre-built agent harness, is in beta. The beta needs no application when you use cloud sandboxes, which Anthropic manages, or self-hosted sandboxes, which run on your own infrastructure. Three prerequisites still apply: credentials for the Claude API or a cloud platform offering the product, a beta header on each request to its endpoints, and an organization without HIPAA readiness enabled.